**I know the Claude API rejects the double beta header on memory calls. Are the AWS and Google Cloud offerings more forgiving about it?**

They aren't. Claude Platform on AWS and Claude Models on Google Cloud (Anthropic managed) apply the rule exactly as the Claude API does: when `managed-agents-2026-04-01` appears next to `agent-memory-2026-07-22` on a memory store call, the response is a 400 error. Memory stores are the beta Managed Agents feature for persisting an agent's knowledge from one session to the next, and on these three platforms their header is `agent-memory-2026-07-22`, sent without the other value.

Be careful with "the AWS offering", because Amazon Bedrock is listed as a separate platform with its own rule. Memory store requests on Amazon Bedrock use `managed-agents-2026-04-01`, and `agent-memory-2026-07-22` should not be sent there.